Deploying more workers won't give an agent web access or MCP access on a newly installed self-hosted Claude Managed Agents server. Those calls run without the workers that poll an environment for work, so worker count has no bearing on them. What they wait on is server configuration: the web tools and MCP servers features start out off, and a server setting turns each one on. Set up whichever the application uses before creating its agents.